While writing typed models for a client library, Hana wants to know what a single memory tool's settings look like once nothing is left unspecified. She needs the field list so that her struct matches.

The object she is after in the Managed Agents API on Amazon Bedrock is `BetaManagedAgentsMemoryToolConfig`. It is the configuration for a specific memory tool, with every default filled in, and it has four fields:

- `type`, which carries the same value as `name`.
- `enabled`, a boolean.
- `name`, the memory tool identifier, such as `memory_search` or `memory_append`.
- `permission_policy`, the permission policy for tool execution.

None of the four is marked optional. That differs from the override object, `BetaManagedAgentsMemoryToolConfigParams`, where `type`, `enabled` and `permission_policy` are optional. Hana models the two as separate structs.